**Claude Mythos Preview has no version number. Which structured outputs behavior does it get?**

It belongs with the earlier models. For structured outputs, that group is Claude Mythos Preview together with every model whose version number is 5.5 or lower, Claude Haiku 5.5 and Claude Fable 5.2 among them. One difference you may notice in a streaming interface is that these models deliver structured output in smaller pieces than later models do. Others matter for correctness: they never return the `schema_enforcement_failed` stop reason, an enum value's capitalization can differ from your schema, and an optional property listed ahead of a required one can be skipped even when the input has a value for it.